A first-year teacher glances down at her plan while twenty-five students wait, hunting for the one reminder she flagged for this moment. Buried in a paragraph of script, it would take too long to spot.

The `k12-lesson-differentiation` skill, included with Claude for Teachers, handles this with the `callout` block in `differentiation.json`, the file holding the lesson's content. A `callout` is something the teacher has to find at a glance in the middle of a lesson. When the teacher plan is written as a Claude Doc, the skill tells Claude to make a `callout` stand apart from the script around it. It gets a block of its own, either a quote block or a one-cell table, and its label appears in bold on the first line of that block.